**A two-block timeline for trimming an async conversation**

A build is pending, last answered with `status: "running"`, when the first summary appears. The earlier messages have to stay, including after the build finishes; removing them makes a request with a later build result fail with a 400 error. A second summary is generated while nothing is running, and now all messages ahead of it may be discarded. Any `tool_addition` or `tool_removal` block in the discarded part stops applying. These summaries are `compaction` blocks from `compact_20260112` on the Claude Messages API. Check the limits of `thread` first if you send that field.